**Project log: replacing a beta MCP tunnel that runs on Docker Compose**

These entries track a Claude Enterprise MCP tunnel whose page shows "This is a beta tunnel". Such a tunnel is replaced with a new one, and the old one serves until members have moved.

**Monday.** The new install passed its test tool call. The old tunnel has to stay healthy meanwhile, and its server certificate expires after 90 days, so I confirmed that renewal on Docker Compose runs on the old host. Noted for on-call: if its token or key leaks, follow the response procedure for a research preview tunnel.

**Tuesday.** The new tunnel has a new domain, which gives each connector a new URL. Setup covered one connector, and an Owner added the other two. The old connectors stay in place for now.

**Wednesday.** Asked members to connect again, using the new connectors.

**Friday.** Someone suggested shutting down the old host today. Declined: members are still connecting, and the old install is stopped only after they have moved and the old connectors are removed.

**Next Wednesday.** Everyone has connected. In **Organization settings > Connectors**, the Owner removed each custom connector pointing at the old domain.

**Thursday.** Retired the old tunnel in the required order of stop, archive, delete credentials. In the old install's directory I ran:

```bash
docker compose down
```

Then I took its renewal job off the host's schedule. After the Owner archived the old tunnel, which is permanent, I deleted the old install's `data/` directory by its full path.